**The proxy timeout alone does not fix long-thinking failures**

The proxy's timeout limits how long the proxy in front of a Claude apps gateway waits for a reply, and hitting it produces the `504` errors seen after long thinking on upstreams other than `provider: anthropic`. Raising only that timeout is not enough. Requests that Claude Code sends without streaming still fail once a reply takes longer than Claude Code's own wait, which is 300 seconds by default. The setting to raise is `CLAUDE_STREAM_IDLE_TIMEOUT_MS`, in a gateway policy.